One request, three changes, one error. A developer at a bike-share operator tried to turn Claude on in a Slack channel, give it new instructions and change its model together. The call failed, and she has started writing rollback code to undo whichever changes went through.

She can delete that code. The Claude Tag API, which changes Claude's settings on Slack channels and workspaces, treats each settings update as all-or-nothing. When it rejects one setting in a request, it stores none of the settings in that request. The rule holds for channels and for workspaces alike.

Her channel therefore still has the values that it had before the call. The next step is to correct the rejected setting and send all three changes again, since the two valid ones weren't saved either. The API is in beta and available to Claude Enterprise organizations only.